Running `setup` again is a recognized repair for an MCP tunnel in Claude Enterprise. `setup` is the tunnel stack's setup component, and a repeat run with a setup token has the same network needs as the first: it must reach `api.anthropic.com` over TCP 443. If the organization has a Claude IP allowlist, Anthropic checks the egress address when setup runs, and setup fails with 403 if that address is missing.